**`StoredMessage` as an intersection with `Anthropic.MessageParam` (Claude API, TypeScript)**

`Anthropic.MessageParam & { id: string }` is an intersection type: a message of any role plus an `id` field. It is the replacement for an interface that extended `MessageParam`, which stops compiling in `@anthropic-ai/sdk` v1.

```typescript
type StoredMessage = Anthropic.MessageParam & { id: string };
```

The cause is that v1 defines `MessageParam` as `UserMessageParam | AssistantMessageParam | SystemMessageParam`. TypeScript lets neither an interface extend a union nor a class implement one. Naming the type of a single role, such as `UserMessageParam`, is the other way out.